# Planning Memo: Caching for an Editor-in-the-Loop Drafting Tool

**To:** the team building the drafting tool on the Claude API

Our tool writes a passage, waits for an editor's notes, then continues. Every request resends the conversation so far, so prompt caching, which bills the cached prefix at the model's cache-read rate, is the first item in the cost plan. No other lever outperformed it on any model or benchmark Anthropic measured, and high hit rates brought agent-loop cost down several-fold.

**Picking the duration.** Loops that wait on people are the case the 1-hour cache duration is meant for, but its writes bill at 2x against 1.25x for the default (confirm against current pricing). The premium is recovered only through avoided misses. We will log request start times and chart the whole spread of start-to-start gaps. An average would hide the shape, and timing from the end of a response would ignore that generation counts against the TTL. Three readings are possible:

- Editors often return within the hour: evaluate the 1-hour duration.
- Pauses fall well short of an hour: price a `max_tokens: 0` keep-alive request, which can win, particularly where the model's cache reads are cheapest.
- Editors return after more than an hour: stay on the default, which costs less there.

**Keeping the prefix intact.** Editors change direction mid-session. Subject to what our model supports, a style change is appended as a `role: "system"` message in `messages`, tools come and go through `tool_addition` / `tool_removal` blocks, and one-turn guidance uses a `clear_at` reminder. The `system` and `tools` fields are not edited.